Two situations rule out switching Claude Desktop to its faster stream of builds: the app was installed from the Microsoft Store, or IT has set a Claude policy on the computer. Outside those cases, users of Claude for Mac and Claude for Windows can opt in. Anthropic gave these availability terms on November 17, 2026, when it announced the release channel called Latest.